**Lower-memory streaming with raw events in the Claude Python SDK**

*I've been using `messages.stream()` with the Claude API in Python, but my code only reads events one at a time and never needs the assembled message. Is there a leaner option?*

There is. Pass `stream=True` to `client.messages.create()` and iterate the result directly. You get the raw event iterator, with lower memory use than the `messages.stream()` helper, which accumulates state as the response arrives.

```python
for event in client.messages.create(
    model="claude-opus-5-6",
    max_tokens=64000,
    messages=[{"role": "user", "content": "Write a story"}],
    stream=True,
):
    print(event.type)
```

Choose this low-level form when events are all you need. If you also want `text_stream` or `get_final_message()`, stay with `messages.stream()`, which remains the recommended helper.